**One ternary to filter page requests in a TypeScript driver**

Continue the request if its URL passes, abort it with `"blockedbyclient"` if it doesn't. That is the whole filter a Playwright-based driver needs to write for the Anthropic TypeScript SDK's beta browser toolset, provided it borrows the URL policy's test rather than duplicating the rules:

```typescript
// isAllowed(url: string): boolean is the function your urlPolicy calls
await context.route("**/*", (route) =>
  isAllowed(route.request().url()) ? route.continue() : route.abort("blockedbyclient")
);
```

Coverage is partial: three kinds of traffic skip the filter, namely redirect hops, WebSocket handshakes and service-worker requests. The call goes in the driver class, on the browser context's `context.route`.